**Can a self-hosted Claude Managed Agents server keep handling requests for a bit after it's told to stop?**

Yes, through `server.shutdown_delay` (environment variable `CMA_SERVER__SHUTDOWN_DELAY`). It is the length of time the server goes on serving once it receives a stop signal. Throughout that window, its readiness probe, the health check that reports whether the server is ready for traffic, answers `not_ready`.

The default is `0s`, so there is no delay unless you add one, and the longest value allowed is `5m`. Write it as a duration, meaning a number followed by a unit:

```yaml
server:
  shutdown_delay: 30s
```

This example goes in the YAML settings file and keeps the server serving for 30 seconds after the signal.